**Q: My Claude Tag Create Bundle call timed out. Since I'm reusing the same name, resending it can't produce a duplicate, can it?**

It can. In the Claude Tag beta API, two Bundles are allowed to share a `display_name`, so sending `POST /v1/organizations/claude_tag/bundles` again creates a second Bundle if the first request went through. After a timeout or a 5xx error, wait briefly and then list the organization's Bundles to see whether yours is already there:

```
GET /v1/organizations/claude_tag/bundles
```

The list is sorted newest first by `created_at`, so a Bundle that was just created appears near the top. Do this check before you send the create request again.